**When is it actually worth letting Claude Opus 5 farm work out to subagents? Ours spun up three just to rename a function.**

Delegation pays off for large tracks of work that are independent and parallelizable, such as a wide multi-file investigation. On small jobs like a rename, it multiplies cost and time. Claude Opus 5 delegates more readily than prior models, so a harness that supports subagents should set limits.

One route is prompt guidance. Tell the model not to delegate work it can finish in a handful of tool calls, not to use subagents to verify or double-check its own work, and to use a single subagent when one is enough. The other route is a deterministic cap on how many agents can be launched.